A small business owner who wants a growth brief to arrive every week has to agree to it explicitly before any schedule exists. The question is put once per run; a yes leads to a schedule with a confirmed day and time, while a no or silence ends the matter for that run. These are the cadence instructions for Claude in marketing-monday, the weekly growth briefing skill of Anthropic's Small Business plugin, which also lists "Do not ask about the schedule more than once" among the things to avoid.